Numbers, names, citations and financial implications are the four kinds of content that most need a human read before Claude Cowork's output goes anywhere. The check applies to everything it produces and should come before sending, publishing or acting. Anthropic's reasoning, given in the Claude Cowork Product Guide, is that "Claude Cowork accelerates your work; it doesn't replace your judgment."